User profiles are how Linked billing, a beta feature of the Claude API for customer-paid usage, represents customers. The developer creates each profile as a record inside the developer's own Claude organization, and the record stands for one customer. When that customer links their Claude organization to the developer's OAuth app, linking creates a connection, which ties the customer's organization to their user profile.